**Why an MCP tool call can be sent twice with different ids**

A trace may show `tools/call` going out as id 1 and then again as id 2 with a user's response attached. Between those two messages, the Model Context Protocol (MCP) server found that it lacked information and answered the first call with an `InputRequiredResult` holding an `elicitation/create` request, and the client showed the user an interface for supplying it. The server's result answers id 2. This retry pattern is the form mode elicitation flow of specification version 2026-07-28.